**Sending even Anthropic API calls through the Agent Proxy**

To make a self-hosted Claude Code runner's Anthropic API calls pass through the self-hosted Agent Proxy, a public beta, along with its other traffic, leave the runner's user a single outbound destination: the proxy's address on its port. DNS is not permitted, and a hosts entry on the runner supplies the proxy host's address. This outbound restriction is called the runner egress rule.